**`usage.output_tokens` on the result message**

In the Claude Agent SDK, `usage.output_tokens` on a result message holds the real output count. The API reports that number when a response ends, and Claude Code adds it to the result. Each result covers only its own turn, and a `query()` call can emit more than one, so the call's main-loop output is the sum across its results. This TypeScript example adds them up:

```typescript
import { query } from "@anthropic-ai/claude-agent-sdk";

let resultOutputTokens = 0;
for await (const message of query({ prompt: "Summarize this project" })) {
  if (message.type === "result") {
    resultOutputTokens += message.usage.output_tokens;
  }
}
```